**Design note: a "residual content" field for a project-cleanup tool**

*Context.* Our internal tool deletes claude.ai projects through the Compliance API, which is available to Claude Enterprise organizations. For a project in the new projects experience, Delete project removes the project with its remote sessions, its attachments and the memory that Claude keeps for it. A 200 means that the project is gone.

*Problem.* The tool currently prints "everything removed" on a 200. That message overstates the result, because six kinds of content can outlast the call: some remote sessions, sessions that predate an upgrade, some scheduled tasks, published artifacts and local files, files that users uploaded, and some chats.

*Decision.* Replace the message with "project deleted" and attach a residual-content field. Three of its entries need special wording.

- **Remote sessions.** The tool must not claim that every remote session was removed. Some of them can remain after the project is deleted.
- **Pre-upgrade sessions.** A project may have been upgraded from a classic project. Up to the moment of the delete, the API lists the earlier sessions under the new project, so they look like part of it. They can nevertheless remain. The tool therefore cannot treat its pre-delete session listing as a record of what was removed.
- **Scheduled tasks.** The delete ends some of the project's scheduled tasks, while others can go on running. The user who owns a task can delete it in claude.ai, so this entry is addressed to task owners.

*Chats.* The delete response does not name the chats that it affects. A chat that remains can be removed separately with `DELETE /v1/compliance/apps/chats/{claude_chat_id}`.